**Decision guide: which part of the SearchAtlas Toolkit fits the task**

The Claude marketplace listing for the SearchAtlas Toolkit plugin names the commands `/build-website`, `/business-report`, `/help`, `/launch-website`, `/my-account` and `/onboard-client`. This guide matches four situations to a command or to the plugin's skill.

**You do not know which command to run.** Start with `/help`. It is the command reference: every `/searchatlas:*` command appears there, along with a description of the SearchAtlas capabilities that the command uses.

**You need a detailed view of one business.** Choose `/business-report`. It is scoped to a single business and gathers its material from SearchAtlas: OTTO project data, brand vault, Site Explorer, Google Business Profile (GBP), pay-per-click advertising (PPC) and LLM visibility, where LLM means large language model. The output is a structured report containing actionable recommendations.

**You are preparing a site that does not exist yet and want a plan.** Choose `/launch-website`. Grounded in live data from the SearchAtlas MCP (Model Context Protocol), it plans the complete launch of a new site. The plan covers site architecture, tracking setup and per-page briefs for search engine optimization (SEO), with keywords, metadata, schemas and FAQs.

**The work is SEO, GBP, PPC / Google Ads or content generation in general.** The `using-searchatlas` skill applies here, since its description says to use it whenever the user works on tasks such as these. It contains a parameter reference for the toolkit, together with golden rules and foundational routing rules.